`/app/` is where the Dockerfile in the Zoom plugin's Linux transcription bot guide (anthropics/knowledge-work-plugins) places the bot's files. The `zoom_meeting_sdk/` directory goes to `/app/lib/`, while the `transcription_bot` binary and the `setup-pulseaudio.sh` script go directly into `/app/`. The script is made executable with `chmod +x`, and the CMD names it ahead of the bot.

```dockerfile
COPY zoom_meeting_sdk/ /app/lib/
COPY transcription_bot /app/

COPY setup-pulseaudio.sh /app/
RUN chmod +x /app/setup-pulseaudio.sh

CMD ["/app/setup-pulseaudio.sh && /app/transcription_bot"]
```